Setting the `thread` request field manually on the Claude Messages API means attaching the `message-threads-2026-08-12` beta header to every request, marking the first turn as a create, dropping `system` and `tools` from later turns, and tracking the whole conversation. Anthropic's SDKs for Python, TypeScript, Go, Java, C#, PHP and Ruby can do all four jobs, holding the conversation in memory, in releases that support message threads (beta). That component, which is preferred over building the field yourself, is the SDK thread helper.